**Why doesn't `*.gov` work?**

*I figured I'd cover every government site in one line, so I added `*.gov` and `intranet` to Allowed network hosts in Claude for Government. Tools in Claude Desktop still can't reach them.*

Claude Desktop ignores both of those entries. In **Allowed network hosts**, the list of hostnames that tools may reach, it skips any name without a dot, like `intranet`, and any wildcard for a whole top-level domain, like `*.gov`.

Enter each full domain name, plus a wildcard for its subdomains:

```
example.gov
*.example.gov
```

Repeat that pair for every domain you need, and replace a short name like `intranet` with its full domain name.